An apiary-management agent on Claude Opus 5 reads hive scales one after another and should hear "Flag sudden weight loss" after each reading. The beekeeper's developer worries that hundreds of repeats will swell the bill.

A turn-scoped reminder on the Claude API solves this. It is a system-role message that clears itself, available in beta as `mid-conversation-system-clear-at-2026-08-21` on the models and platforms that support mid-conversation system messages:

```json
{"role": "system", "content": "Flag sudden weight loss.", "clear_at": "next_user_message"}
```

The loop appends a new copy after each `tool_result` message and never removes older ones. A copy renders for one turn; afterward it costs no input tokens but still counts as part of the prefix. It cannot carry `cache_control`, which returns a 400. If the agent moved to Claude Sonnet 5.5, the reminder should not follow every tool result, since that model can ignore it.